# Worked Example: Pricing a Claude Sonnet 5 Workload

A team processes documents with Claude Sonnet 5 (`claude-sonnet-5`) and expects 20 million input tokens and 3 million output tokens in a month. Prices are per million tokens (MTok).

**Standard rates.** Input is $2 / MTok and output is $10 / MTok.

- Input: 20 × $2 = $40
- Output: 3 × $10 = $30
- Total: $70

**Batch rates.** The Batch API takes 50% off both input and output, so the same volume costs $20 plus $15, or $35.

**Prompt caching rates.** Caching has separate prices for writing content to the cache and reading it back. On Claude Sonnet 5 they are:

| Operation | Price |
| :-- | :-- |
| 5-minute cache write | $2.50 / MTok |
| 1-hour cache write | $4 / MTok |
| Cache read | $0.20 / MTok |

Suppose, outside of batch, 1 million tokens are written at the 5-minute rate and 10 million tokens are read from cache. The write costs $2.50 and the reads cost 10 × $0.20 = $2, for $4.50 in all. Sending those 11 million tokens as ordinary input would cost $22.

**Repricing for another model.** The $0.20 figure is 10% of the base input price of Claude Sonnet 5, and that ratio is not universal. Claude Opus 5.6, Claude Opus 5.5, Claude Sonnet 5.6 and Claude Sonnet 5.5 charge 5%. Claude Fable 5.2, Claude Mythos 5.2, Claude Fable 5.1 and Claude Mythos 5.1 charge 2.5%. On Claude Sonnet 5.6, whose input price is also $2 / MTok, 5% works out to $0.10 / MTok, so the same 10 million reads would cost $1.